Adding a custom Agent Skill to Claude Code means putting files on disk, with nothing uploaded through an API. Create a directory, give it a `SKILL.md` file (the Skill's metadata and instructions), and Claude finds and applies it automatically. Placement sets the scope: a Skill meant for one project belongs in `.claude/skills/`, while a personal Skill belongs in `~/.claude/skills/`.